A feature that has not yet joined the standard Claude API can still be used, provided the request opts in. Take server-side clearing of old tool results and thinking blocks, known as context editing: it is in beta, so a Messages API call that uses `context_management` has to include `context-management-2025-06-27`. That string is a beta header, the general means on Claude Platform by which developers reach experimental features and new model capabilities early.